**Does MCP install consent make malicious commands impossible?**

*I thought that once an MCP client follows SEP-1024, a bad server config can't execute code on my machine. Right?*

Not quite. What SEP-1024 (created 2025-07-22, status Final) prevents is *silent* execution. A Model Context Protocol (MCP) client offering one-click local server installation must show the command and get your explicit approval first, and it must not proceed if consent is denied or never given. That counters arbitrary code execution because a command hidden in a crafted configuration can't run unseen. You can still click approve on a malicious command despite the warning, though. SEP-1024 calls this remaining risk "user override." The proposal is a historical record, and the current MCP specification governs.